At a furniture retailer, a nightly back-office job rewrites product descriptions with Claude. The job is already registered in Okta as a service application, which gives it a machine identity. Its developer would like that same identity to get the job into the Claude API, so that she can stop pasting a separate secret into the scheduler.

Claude Platform supports this through Workload Identity Federation (WIF), which lets a workload authenticate to the Claude API with short-lived identity tokens from its own identity provider. Okta service application identities can be federated this way, so the identity the job already has is the one to use.

WIF is built on three concepts worth learning first: service accounts, federation issuers and federation rules. The Okta-specific steps are in the guide "Use WIF with Okta" at https://platform.claude.com/docs/en/manage-claude/wif-providers/okta.